# How to Wire the Zoom Video SDK into Nuxt 3 and Vue 3

These steps draw on the Framework Integrations guide in the Zoom plugin, a partner-built Claude plugin in anthropics/knowledge-work-plugins. The guide states that the Video SDK must run client-side.

**Step 1: Provide the SDK from a client-only Nuxt 3 plugin.** Create `plugins/videosdk.client.ts` and return the SDK under the key `zoomVideo`.

```typescript
import ZoomVideo from '@zoom/videosdk';

export default defineNuxtPlugin(() => {
  return {
    provide: {
      zoomVideo: ZoomVideo,
    },
  };
});
```

**Step 2: Read it in a page.** In `pages/video.vue`, write `const { $zoomVideo } = useNuxtApp();` and then call methods such as `$zoomVideo.createClient()`.

**Step 3: Model the session on the Vue 3 component.** The guide's Composition API example, `components/VideoSession.vue`, uses `<script setup lang="ts">` and imports `ZoomVideo, { VideoClient, Stream, VideoQuality }` directly from `@zoom/videosdk`. Its `defineProps` call declares `topic`, `signature` and `userName`. The client, the stream, the `isJoined` flag, the video container element and the participants list each live in a `ref()`.

**Step 4: Join.** Pass the three props to `join`, and request the media stream once that call has resolved. The last line refreshes the participants list.

```typescript
const joinSession = async () => {
  if (!client.value) return;

  await client.value.join(props.topic, props.signature, props.userName);
  stream.value = client.value.getMediaStream();
  isJoined.value = true;
  updateParticipants();
};
```

**Step 5: Add a mute button.** One function covers both directions by checking the current audio state on the stream.

```typescript
const toggleMute = async () => {
  if (!stream.value) return;
  const muted = stream.value.isAudioMuted();
  if (muted) {
    await stream.value.unmuteAudio();
  } else {
    await stream.value.muteAudio();
  }
};
```